**Are "async tools" one feature or two? I keep seeing the name attached to both the Messages API and Managed Agents.**

The name covers two launches from the same day, December 9, 2026. One was on the Messages API, where your application can answer a slow tool call immediately and deliver the result later. The other was a beta for Claude Managed Agents, where the agent keeps working while its tool calls run.

In Managed Agents, you opt in when you create a session by setting this field:

```json
"async_tools": {"type": "enabled"}
```

Turning it on changes how your client answers tool calls, so read the Managed Agents async tools guide and review your tool-handling code before you enable it.